**What does `url_not_allowed` mean, and why does it never come from search in my `limited` environment?**

The two tools react differently to a host that the environment excludes. In a Claude Managed Agents (beta header `managed-agents-2026-04-01`) cloud environment with `limited` networking, `allowed_hosts` is applied at runtime to both web tools. If `web_fetch` is asked for a URL whose host `allowed_hosts` does not match, the call returns a `url_not_allowed` error result. `web_search` filters instead: results from unmatched hosts are left out of what the agent receives. So with `allowed_hosts` of `["arxiv.org"]`, fetching a `docs.example.com` page yields the error, while a search simply contains no results from that host.